Subagent transcripts in Claude Code persist independently of the main conversation. They're stored in separate files, so they are unaffected when the main conversation compacts. They also persist within their session. After you restart Claude Code, you can resume a subagent by resuming the same session that it ran in.